# How to let developers sign in to your Claude Code gateway with Okta

Company-account sign-in replaces per-developer gateway keys. It requires Claude Code v2.1.347 or later, an LLM gateway reached through `ANTHROPIC_BASE_URL`, and a gateway that accepts your identity provider's tokens. Okta, Microsoft Entra ID, and other OpenID Connect providers that need no client secret all work.

1. **Register a client.** Add Claude Code to Okta as a native or public client and copy its client ID. Don't reuse a Claude Desktop client: a second registration lets you turn off each app's sign-in separately.
2. **Add the redirect address**, where the provider returns developers after sign-in. Okta requires an exact port, so choose one, for example `http://127.0.0.1:53180/gateway-sign-in/callback`. Entra ID uses `http://127.0.0.1/gateway-sign-in/callback` instead.
3. **Write the settings** in `managed-settings.json`, with `inferenceIdpOidc` describing the provider:

```json
{
  "env": {
    "ANTHROPIC_BASE_URL": "https://llm-gateway.example.com"
  },
  "inferenceIdpOidc": {
    "clientId": "YOUR_CLIENT_ID",
    "issuer": "https://YOUR_ORG.okta.com",
    "redirectPort": 53180
  }
}
```

   An Entra ID setup drops `redirectPort` and uses the issuer `https://login.microsoftonline.com/YOUR_TENANT_ID/v2.0`.

4. **Have a developer sign in** once the settings are deployed. In a terminal, they run `claude`, run `/login` if no sign-in screen opens by itself, press Enter, and finish on the browser page. In VS Code, they send a message, click **Cloud gateway**, then click **Sign in**.
5. **Verify.** The developer runs `/status`, and the `Gateway sign-in` line should name their account.

The rollout also needs the application assigned to the right users and the gateway checking every token it receives.